To keep a workspace's Sealed Safety Data in your own Amazon S3 bucket under Enterprise Frontier Safeguards, a beta offering on Claude Platform, you need a file that creates the AWS resources and the commands that deploy it. Both come prefilled from the Claude Console: open the **Connect storage** dialog, enter the bucket's details, and stop at **Create in AWS**. Keep a copy, since they are no longer displayed once the setup test passes. If another person handles AWS, pass everything along and wait until their run is done before clicking **Test setup**.